Marking a step as successful because its phase closed is a mistake in Claude Managed Agents (beta) dynamic workflows. Phase events track which phase is open, and a closed phase may not have finished its work, while the run's outcome is reported by `workflow_run.status_ended`. A second mistake is keying a lookup table on phase names, which can repeat within a run. Key the table on each phase's `id`.